During a hunt for lost reasoning on Claude API models with preserved thinking (Sonnet 5.5+, for example), any change in the system prompt between requests looks like the culprit, since `thinking` blocks are validated against that prompt. Some changes are legitimate, though: the user pressed reset, a new conversation began, or compaction finished and the next request carried no thinking blocks. To keep an investigator from misreading those expected diffs, the application declares each of these deliberate re-render boundaries in its logs.